Yusuf teaches an evening class in visual communication, and his handout sends students to a separate Anthropic website for their layout exercises. He is planning next term's material and wants to know whether that address will keep working or whether he should point students somewhere else.

The product behind that address is Claude Design, and Anthropic has moved it into Claude. Its changelog, in the entry announcing that Claude Docs, Claude Slides, and Claude Design were out of beta, said that "The standalone site at claude.ai/design stays up until December 14, 2026." Standalone here means the separate site, as opposed to Claude Design inside Claude itself. Yusuf can keep claude.ai/design in handouts used before that date. For anything later, he should direct students to Claude Design within Claude, which Anthropic said is available on every plan, including Free.